**Joint search over model, effort and thinking**

A dedicated latency search handles optimization of a Claude-powered app when the goal is a shorter wait. It works in two stages. First it measures model choice, `effort` and thinking together, as whole configurations. Then it takes the best of those configurations and tries the remaining changes on them in combination. An eval hill-climb loop, which edits one thing per round and reruns a fixed eval, cannot cover combinations in this way, so the search should be planned before any rounds are scheduled.